`name`, in the YAML frontmatter of an Agent Skill's `SKILL.md` file, holds what the Skill is called and follows four rules:

- It is no longer than 64 characters.
- It uses only lowercase letters, numbers and hyphens.
- It contains no XML tags.
- It contains no reserved words.

```yaml
name: bigquery-skill
```

That value fits the length and character rules, while `BigQuery_Skill` would break the character rule through its capitals and its underscore. Claude has this field pre-loaded at startup, along with the Skill's `description`.